A bike shop's repair-advice script has two branches: one for Claude models that reason on their own, and one for models that reason only when asked. The owner's nephew, who maintains it in Python, wants a single request.

Setting the Messages API `thinking` parameter to `{"type": "adaptive"}` gives him that. With adaptive thinking, Claude determines per request whether to think, and the same request works on supported models that think by default and on those that think only when asked.

```python
client = anthropic.Anthropic()

response = client.messages.create(
    model="claude-opus-5-6",
    max_tokens=16000,
    thinking={"type": "adaptive"},
    messages=[{"role": "user", "content": "The chain skips only in the two smallest cogs after a cassette swap. What is the likely cause?"}],
)

for block in response.content:
    if block.type == "text":
        print(block.text)
```

The loop prints only text blocks, so it works whether or not the response includes a thinking block.